Someone who runs paid campaigns on Facebook and Instagram through Meta Ads, or on TikTok Ads, LinkedIn Ads, Pinterest Ads or Snapchat Ads, can build those campaigns, edit them and get reports on them while working in Claude. The Claude marketplace plugin for this job comes from Windsor.ai, works through Windsor.ai, and is called Windsor.ai for Social Ads.